**Q: I'm new to this and I keep guessing what to post next. Can the Instagram Insights – Automations.app plugin help me test ideas in a more organized way?**

It can help you plan tests. The plugin includes a skill named instagram-content-experiments, which plans experiments for three Instagram formats: Reels, Stories and carousels. The Claude marketplace listing describes those experiments as "grounded in Insights," meaning that the plans rest on Instagram Insights, your account's analytics data. The skill's stated job is planning, and all nine skills in Instagram Insights – Automations.app are read-only. It works from authorized exports or data already available in your host, and the plugin is intended for professional accounts.